**Briefing: What Drives Token Cost in Claude Code**

*Based on Lydia Hallie's article of July 7, 2026, "Choosing a Claude model and effort level in Claude Code."*

**Terms.** Tokens are the pieces of text that a model reads and generates. The model setting decides the price of each output token. The effort level decides how much work Claude chooses to do on each turn.

**Routine work.** At the same effort level, both a larger and a smaller Claude model generally produce the right result. The larger model adds verification steps, consumes more tokens and charges more for each, so using the smaller model during routine stretches saves real money with no loss of quality.

**Hard, multi-step work.** Here the smaller model grinds toward the limit of its ability and burns iterations, while the larger model meets the same quality bar in fewer steps. On tasks that genuinely stretch the smaller model, the larger one's total cost per task can come out lower despite its higher per-token price. Hallie considers it more important that the larger model can complete tasks the smaller one cannot, even at the highest effort settings.

**Model generations.** Following the launch of Claude Opus 4.8, Anthropic reported from its own testing that Opus 4.8 at default effort produces better results than Claude Opus 4.7 at default effort on the same task, for about the same number of tokens.

**Limiting spend.** Effort influences token use but imposes no ceiling, and Claude may finish before going as far as the setting permits. `max_tokens` is the system's single hard cap; it cuts a response off mid-stream and is mostly relevant to API developers. Hallie finds softer controls more helpful, namely task budgets or a request for brevity in the prompt. These act as guidance rather than a wall, and the model looks to wrap up when it nears the limit.